**Q: Where's the control for picking another model in a Claude chat? The one I want doesn't seem to be listed.**

Look beside the send button, where the name of the model is shown. Click that name, then choose a model. If the one you're after isn't visible, click "More models" to see additional options. Your choice applies starting with Claude's next response. One model you won't be able to select on the Free, Pro, Max, and Ultra plans is Claude Sonnet 4.6, which Anthropic removed from this selector as of December 8, 2026, recommending Claude Sonnet 5.5 as the replacement.